**I've been planning a maintenance window to bounce `mcp-proxy` once the new certificate is in place. How long should I block off?**

You can skip the bounce. In a Docker Compose deployment of MCP tunnels for Claude Platform (research preview), the proxy polls the file named by `tls.cert_file` and reloads it automatically, so a renewed server certificate needs no restart. That setting sits in `config/mcp-proxy.yaml`:

```yaml
tls:
  cert_file: /data/tls.crt
  key_file: /data/tls.key
```

The behavior is the same in both install flows. It holds when the setup component's `renew-cert` command does the renewal (programmatic access), and when you sign a new certificate with `openssl` and replace `data/tls.crt` yourself (manual).